**Reviewing Bedrock and async code for the 1.0 Python release**

Two patterns in existing Python code stopped behaving as before on August 20, 2026. The first was leaving the AWS region unset and counting on a fallback to `us-east-1`; `AnthropicBedrock` began raising an error in that case, so a region had to be configured. The second was parsing a raw response from the async client without awaiting it. Results of `.with_raw_response` on that client needed this form:

```python
await response.parse()
```

Both changes came with v1.0 of the Anthropic Python SDK.